Every line of a university lab's workspace-provisioning script goes through a path marked "beta," and a reviewer asks whether a stable path exists yet.

It does. On September 30, 2026, the Admin API methods for organization info, members, invites, workspaces, API keys, rate limits, service accounts, workload identity federation, customer-managed encryption keys, and compliance settings left beta. They became callable under `client.organization` in the SDKs and `ant organization` in the CLI, in these releases:

- Python SDK 1.10.0
- TypeScript SDK 0.130.0
- C# SDK 12.52.0
- Go SDK 1.77.0
- Java SDK 2.67.0
- PHP SDK 0.53.0
- Ruby SDK 1.75.0
- `ant` CLI 1.37.0

The lab upgrades to the release for its language and switches the prefix. Those releases also kept `client.beta.organization` and `ant beta:organization`, so the upgrade and the renaming need not happen together.